For finding a restaurant and reserving a table somewhere in the United States, the Claude marketplace lists a plugin built around that job. It covers both steps, discovery and booking, and its marketplace page names the United States as the area across which it works. The plugin is Resy, and these claims about its purpose and coverage come from its listing at claude.com/marketplace/plugins/resy.